**Worked example: a morning with the solstone connector**

Suppose a user keeps a journal in solstone, a personal journal platform, and has added the solstone connector to Claude. The connector lets Claude work from that journal. The four requests below are illustrations, and each matches a use that solstone names in its Claude marketplace listing.

*Before a meeting.* The user is about to meet someone and asks Claude to look that person up. Claude draws on the solstone journal to do it.

*Returning to a project.* The user asks to be caught up on a project, and Claude works from what the journal holds about it.

*Checking a conversation.* The user wants to know what was said in an earlier conversation, and Claude finds it in the journal.

*Keeping a detail.* The user tells Claude to remember something. This request adds to the journal: Claude saves a note there.

For this work the connector gives Claude 13 tools. Grouped by how their names begin, they are:

- Four `get_` tools: `get_activity_sources`, `get_entity`, `get_transcript`, `get_week`
- Four `list_` tools: `list_activities`, `list_entities`, `list_facets`, `list_transcripts`
- Two names ending in `_memory`: `recall_memory`, `save_memory`
- Three others: `fetch`, `search`, `suggest_correction`

The first three requests in the example look for material already in the solstone journal, while the fourth leaves a new note in it.